The upload step in an airline's build pipeline succeeds, and the verification step right after it fails. The job publishes a new version of a crew-scheduling add-on for Claude, then tries to fetch the version history to confirm that it arrived. Its key was created with permission to write only.

In the Plugins API for Claude Enterprise, `write:plugins` grants no reads, so these two calls depend on different scopes:

```text
POST /v1/organizations/plugins/{plugin_id}/versions   needs write:plugins
GET  /v1/organizations/plugins/{plugin_id}/versions   needs read:plugins
```

The pipeline does not have to juggle two secrets, because a single key can carry several scopes. The organization's primary owner creates an Enterprise Admin API key with both `read:plugins` and `write:plugins` on the API settings page in claude.ai, and the job uses it for both steps. The API is unavailable to Claude Console organizations and to organizations with HIPAA readiness enabled.